The `## Business context` owner profile template in the `smb-onboard` skill of Anthropic's Small Business plugin has fifteen fields: Business, Size, Top headaches, Connected tools, Country, Currency, Financial year end, Weekly cadence, Website, Brand colors, Logo, Output preference, Notion destination, Canva brand kit and Onboarded. Size counts people including the owner, Top headaches holds three items, Weekly cadence records a trigger phrase and day, and Onboarded is a YYYY-MM-DD date.